**Self-hosted runner sessions that move to a new runner**

The self-hosted runner in Claude Code 2.1.309 handles sessions that move to a new runner better than before. Claude now sees the tool call that was interrupted. That call is marked as outcome unknown, so its result is presented as neither a success nor a failure.